**Checking the CA certificate before a tunnel connection: whose job is it?**

Before any connection reaches the proxy in your network, someone has to confirm that the CA certificate you registered is valid. With MCP tunnels on Claude Platform, a research preview that links a workspace to private Model Context Protocol servers, Anthropic performs that check. Two other tasks sit with Anthropic as well: controlling access to the tunnel, and confining Claude's requests to tunnels that your organization owns. Together these three tasks make up Anthropic's column of the shared responsibility model.